# Policy memo: what our retry layer may send back to the Claude Messages API

A successful response is not automatically a usable one, and a resend is not automatically a fix. Our retry layer reads `stop_reason`, the field that explains why Claude stopped generating, before it acts. That value decides whether we keep the output, continue the conversation, retry, or switch to another model. The rules below cover three cases.

**Rule 1: `max_tokens`.** The output reached the `max_tokens` limit that we set in the request. Either raise that limit or continue the response. If the cut-off output ends in an incomplete tool use block, retry with a higher limit; with strict tools, do so after any `max_tokens` stop. Requests that enable Resumable Messages (beta) follow that feature's steps instead.

**Rule 2: `schema_enforcement_failed`.** In rare cases the output doesn't match our schema. The response is thrown away, and none of its tool calls may be executed.

**Rule 3: `end_turn` with no content.** Never return a finished or empty response to the API with nothing added. Claude has concluded that it is done and will remain done, so an unmodified retry yields nothing new. Work in this order:

1. Make sure that no text block directly follows a tool result in the history.
2. Skip the unmodified retry.
3. Only if responses are still empty, append a new user message: `{"role": "user", "content": "Please continue"}`.

Step 3 is prohibited while an async tool call is still running. In that case the async tools procedure for empty responses takes over.